For a language-learning startup, the dream is a single command that makes a brand-new Claude API workspace and fills it with the tutoring agents. Diego put both in one Terraform configuration and expected resource ordering to sort it out.

Ordering doesn't help here. Anthropic's Terraform provider authenticates before it plans, and the credential determines the workspace. One `terraform apply` therefore can't both create a workspace and manage Managed Agents resources inside it.

Diego splits the work into two configurations:

1. The first creates the `anthropic_workspace` and an `anthropic_federation_rule` for it. A federation rule lets a workload, such as a CI job, exchange its identity token for a short-lived access token that acts as a service account in the workspace.
2. The second holds the Managed Agents resources and runs with a credential for the new workspace.